# How to report a bug from the Claude Code VS Code extension

The Claude Code extension for VS Code has a built-in problem report, so you can describe a bug without leaving the editor. The feature requires Claude Code v2.1.229 or later.

**1. Open the report.** There are two ways to do it, and both start in the prompt box, the field where you write messages to Claude.

- Click `/` in the prompt box to open the command menu, then click **Report a problem**.
- Type `/bug` or `/feedback`. Either command opens the report.

**2. Prefill it if you like.** The typed commands accept an optional description, and whatever you write after the command appears in the report as its starting text. For example:

```text
/bug The chat panel went blank after I reloaded the window
```

Leaving the description out also works, because it is optional.

**3. Submit.** If you are signed in to Anthropic on a first-party connection, meaning that Claude Code connects to Anthropic rather than through a third-party provider, Claude Code sends the report to Anthropic when you submit it. Both conditions matter. On a third-party provider, or without Anthropic credentials, nothing is sent.

**Another place for bugs.** The GitHub issues at https://github.com/anthropics/claude-code/issues let you search for a bug or file one. A search there can show whether someone has already described the behavior that you are seeing in the extension.

These steps assume that product feedback is on. Where it is turned off, for example by an organization's policy, the report doesn't open.